**Q: One of our MCP servers is slow. I assume the only option in Claude Desktop is raising `mcpToolTimeoutSec`, which I'd rather not touch for a single server?**

There is a per-server option. Claude Desktop v4.29.0 (2026-10-27) added `toolTimeoutSec` to local and remote entries of `managedMcpServers`, the managed key that holds your MCP server entries. It sets how many seconds Claude waits for one tool call to that server, and it accepts values from 5 to 3,600.

For the server whose entry sets it, `toolTimeoutSec` is used in place of `mcpToolTimeoutSec`. Adding `"toolTimeoutSec": 600` to the slow server's entry, for example, lets a single call to it take up to 600 seconds, and you can leave `mcpToolTimeoutSec` as it is.